A new Claude Code cloud session can reach common package registries and other allowlisted domains with no network configuration on your part. That access level is called **Limited**. If a project needs different network access, environment variables, or a setup script that runs before sessions start, you can either edit the existing configuration or add more cloud environments. For a first project none of this is necessary, because these starting settings work as they are. They belong to the cloud environment named **Default**.